**Runbook: handling a session alert in Claude Managed Agents**

This runbook assumes that webhooks are set up for Claude Managed Agents (beta) and raise an alert on three occasions: a session going idle, reaching its budget, or terminating.

**Alert: session idle.** Find out why it went idle before taking any other step. An idle alert should always come with that check.

**Alert: budget reached.** The `budget` setting (`Budget` in the C# and Go SDKs) is a spending cap that belongs on every session and every deployment, sized to what a run is expected to cost. Verify the unit first, because the amount is in cents. An engineer who typed "500" capped the run at $5, and a $20 cap would be "2000". If the unit was right, compare the cap with your cost estimate for the run.

**Alert: session terminated.** Save the events that you want to keep to your own logs.

**Scheduled review.** Teams that want each transcript read can add an offline review job. It is optional, you operate it yourself, and it reads a session's events. Run it on a schedule over every session that went idle or terminated.

**Cleanup.** Delete sessions that you no longer need, after the review has read them and the events are stored. Deletion is your task: a session is a stateful resource, and its transcript persists until you remove it. Zero data retention (ZDR) does not change this for most deployments, since Managed Agents is not eligible for ZDR apart from self-hosted Managed Agents under Legacy ZDR.